When a tool is defined in a Claude API request yet regex tool search doesn't surface it, uppercase versus lowercase is not to blame, since matching ignores case. The real issue is that Claude's pattern didn't match the tool. Four fields deserve a look, as all are searched: name, description, argument names and argument descriptions. The match can be tried locally in Python, using `re.search` with the `re.IGNORECASE` flag:

```python
import re; re.search(r"your_pattern", "tool_name", re.IGNORECASE)
```